Imagine a security control in claude.ai marked Accepted risk, then attested to again as Completed. Provided the page does not refuse the save, the new value, time and other fields take the place of the old ones. The written answer, called the comment, is less predictable, since it may be kept, replaced, or deleted. This follows from how the Security posture page's data is held: for each control, Anthropic stores the latest attestation, consisting of fields and a comment.